**Worked Example: From an Objective to Running Campaigns with Adspirer Retail Media Ads**

This walk-through follows one objective through Adspirer Retail Media Ads, the Claude marketplace plugin for Amazon Ads and Walmart Connect. The capabilities described are those that the plugin's listing claims.

1. **State the goal.** Strategy belongs to the user, who gives it in conversation instead of working through dashboards. The listing's sample objective is "grow units sold while holding ACoS under 20%". ACoS is advertising cost of sales.

2. **Let the agent build.** The plugin converts an objective like this into Sponsored Products, Sponsored Brands and Sponsored Display campaigns. It researches keywords, handles match types, and sets up product and category targeting. It also writes the ad copy and headlines.

3. **Review before launch.** Each new campaign starts paused. The listing says that nothing goes live without the user, who approves the moves.

4. **Refine the targeting.** The agent harvests search terms that convert from the search term report. It prunes the negative keywords and ASINs (Amazon product identifiers) that are draining budget.

5. **Tune the spending.** Bids, placement multipliers and dayparting (scheduling ads by time of day) are managed by the plugin. It paces spend through the day and shifts budget toward what is converting.

6. **Keep going with sign-off.** Optimization continues after launch with the user's sign-off. The agent refreshes copy and headlines, and whenever something needs a human call, it flags the matter.